**Is `expires_at` a lifetime or a timestamp, and how often do I rewrite it?**

*Writing a Linked billing customer's access token into an agent sandbox for the Anthropic SDK to read.*

It is a timestamp: the token's expiry time in Unix seconds. The file is `credentials/customer.json`, in the same configuration directory as the `configs/customer.json` profile, so the `configs` and `credentials` folders are siblings.

```json
{
  "type": "oauth_token",
  "access_token": "sk-ant-oat01-...",
  "expires_at": 1793635200
}
```

Put the file in place before the agent starts, then write it again right after each refresh that your back end performs. The SDK picks up the new token with no restart. Linked billing is part of the Claude Platform OAuth beta.